**"Rate chats" setting**

"Rate chats" is the name of an organization setting on Claude Team and Enterprise plans. It controls thumbs up / thumbs down feedback, meaning whether members of the organization can submit those ratings to Anthropic. The setting is presented as a toggle, and the people who can manage it are the organization's Primary Owner and its Owners.